**Worked Example: Publishing an April Close Packet**

The close-month skill in Anthropic's small-business plugin illustrates its final output with a business called Okonkwo Mechanical:

> "April closed at USD 84,200, up 6% on March. Margin held at 38%. Two receipts outstanding. The 30-day forecast is USD 11,400 net at the midpoint — Rosewood's USD 12,400 is the swing."

The summary draws on both the closed books and the forecast. That reflects the skill's instruction to merge the packet's parts rather than staple them together. The full packet is meant to read in four stages: what the month was, what the books say, what the next 90 days look like off those books, and what is still open.

Suppose the owner runs this close in May and leaves `--month` unset. The argument takes `YYYY-MM` and defaults to the previous calendar month, so April is closed. The other argument, `--save-to`, defaults to `files`, meaning Drive / OneDrive, and also accepts `desktop` or `both`. To keep copies in both places the owner would pass:

```
--save-to both
```

Suppose also that the close removed a duplicate vendor charge, or finally matched a settlement, and the forecast moved as a result. The skill tells Claude to point out the difference from last month's forecast.

Delivery depends on the recipient. The packet is saved to the owner's own drive automatically. If the owner wants the accountant or anyone else to receive it, Claude is told to draft the message, show it and wait for approval before sending.